**Our gateway resells Claude through Microsoft Foundry, so I assumed Foundry has its own call for registering customers. Am I missing it?**

There's nothing to find. Microsoft Foundry doesn't have the `/v1/user_profiles` endpoints, and neither do Amazon Bedrock or Vertex AI. A user profile is the record that attributes Claude requests to one of your end customers, so that a safety enforcement action can apply to that customer instead of your whole organization. Create those profiles in a Claude API organization. If you also serve traffic through Bedrock or Vertex AI, an organization on Claude Platform on AWS works for those two platforms as well. Before sending an ID on Foundry, link the organization that holds your Foundry resource; this covers only deployments hosted on Anthropic.